**We've been using the advisor tool on the Claude Messages API for a while. Can I carry my `max_uses` and `caching` settings, and my result parsing, over to Managed Agents?**

No. The two surfaces differ in configuration and in delivery. On the Messages API the advisor is a server tool, `advisor_20260301`, and advice comes back in `advisor_tool_result` blocks. In Claude Managed Agents (beta), the advisor is the `advisor` member of the agent's `multiagent` block, and that member has no `max_uses`, `max_tokens`, or `caching` field. It takes only `type` and `model`, as in `{"type": "enabled", "model": "claude-opus-5-6"}`.

Your parsing code has to change too. Managed Agents delivers advice through thread events, specifically an `agent.thread_message_received` event to the primary thread, so code that looks for `advisor_tool_result` blocks will find none there.